**Who runs the tool function in multi-turn tool use**

When an application on the Claude API gives Claude its own tool functions, Claude does not call those functions itself. That job belongs to the developer's server. If Claude needs `add_duration_to_datetime`, it says so in its response, the server executes the function, and the output travels back to Claude in the next message. The request from Claude is carried in a ToolUse block, and the reply from the server is carried in a ToolResult block. This exchange can repeat several times for one user question.